**When the policy itself needs repair**

Sometimes the obstacle to a passing **Claude Approvals** check is the policy file rather than a missing reviewer. The pull request's change may break a policy file, or the policy file on the default branch may be unusable. In both situations the file has to be fixed before the check can pass. Claude Approvals titles the first case **This change breaks a policy file** and the second **Default branch policy file cannot be used**.